**Q: My change to the Anthropic C# SDK is technically breaking, though tiny. I should mark the commit with `!` to be honest about it, shouldn't I?**

No. In the anthropic-sdk-csharp repository, a `!` or a `BREAKING CHANGE:` footer makes release-please, the release automation, cut a major version of the `Anthropic` package. For the pre-1.0 platform packages, the same marker produces a minor version. The repository's CLAUDE.md guide says major bumps are rare and a maintainer call, and that a small, technically-breaking change doesn't warrant one. The place to be open about the break is the pull request: describe the compatibility impact there and leave the marker off the commit.